Six weeks into a trial of Claude, a sponsor at a commercial lender has timing figures but wants another sign that people have truly taken to it. Anthropic's Claude adoption roadmap for financial firms names one: a strong signal that a pilot is working is when champions, the members of the pilot teams, start to build their own skills. A skill in this sense is a workflow encoded so that Claude can run it again.

Anthropic illustrates the idea with a credit analyst. She takes the memo workflow she has been running by hand and turns it into a skill with the firm's template, credit policy and approval flow embedded. The rest of the organization can then begin using that skill immediately. The sponsor can ask each pilot lead whether anyone has converted a manual workflow this way, and count the answers alongside the timing figures.